Document processing with Nutrient can be added to Claude Desktop through an extension that runs locally. In technical terms, this extension takes the form of an MCP (Model Context Protocol) server of the stdio kind, where stdio is short for standard input and output. The Claude marketplace lists this local, stdio-based extension under the name Nutrient DWS.